Two older ways of feeding `AGENTS.md` to Claude Code remain harmless now that v2.1.277 and later read the file on their own. With a symlink from `CLAUDE.md` to `AGENTS.md`, the content is read a single time whether you leave the link or delete it. With a `CLAUDE.md` that holds the import `@AGENTS.md`, the choice turns on two questions. If the file has no other content, remove it. If some sessions are unable to load `AGENTS.md` directly, hold on to it.